The Description-Discernment loop is iterative. As taught in Claude Academy's "AI Fluency for K-12 Educators" course, the loop alternates between describing what is wanted from an AI model (Description) and judging what comes back (Discernment). A first prompt rarely gets the result right, so the person refines it, using what each AI response teaches them to make the next request sharper.